In Claude Code's plan mode, shell commands can be handled in two ways. By default, the auto mode classifier can review them during planning, provided auto mode is available. The alternative is a permission prompt for each command that falls outside the built-in read-only set. A user who prefers the prompts changes **Use auto mode during plan** in `/config` or writes `false` for the matching Boolean key, `useAutoModeDuringPlan`. A value of `true` and an unset key both give the default behavior.